The legacy Usage and Cost API (`/v1/organizations/usage_report/messages` and `/v1/organizations/cost_report`) is not available to Claude Enterprise (claude.ai) organizations. These organizations use the Usage and Cost Analytics API, which is in beta, and authenticate with an Analytics API key. Claude Enterprise parent organizations don't appear in Claude Console and carry no Admin API keys. For them, the Analytics API key is the only path to usage and cost data.